**System prompt or user message? I'm removing assistant prefill for Claude Sonnet 5.6 and can't decide where each piece belongs.**

Sort each prefill (a prewritten last assistant turn, which Claude Sonnet 5.6 rejects with a 400 error) by its purpose. Three kinds go in the user turn of the Messages API request. For unwanted refusals, clear instructions in the user message are usually enough. Context reminders move there too. So do continuations, with wording such as "Your previous response was interrupted and ended with `[previous_response]`. Continue from where you left off." The system prompt takes one kind: if a prefill existed to skip preambles, ask there for a direct answer. This applies to code from Claude Sonnet 4.5, Sonnet 4 and Haiku 4.5.